`confluent-cloud-provider-integration` is a skill included in the Streaming Skills Plugin in the Claude plugin marketplace. It guides a user through two steps with a Confluent Cloud provider integration: setting it up and validating it. The aim is for fully-managed connectors and Tableflow to reach cloud provider (CSP) resources via a short-lived assumed identity.